`message_start` supplies only the initial value for the answering model when a Claude API stream uses server-side fallback, the beta (header `server-side-fallback-2026-07-01`) that retries a refused request on another model in the same call. Each later `fallback` block marks a handover, and its `to.model` replaces the stored value. In this Python SDK loop, `stream` is the result of a streaming `client.beta.messages.create` request with fallback enabled:

```python
model = None
for event in stream:
    match event.type:
        case "message_start":
            model = event.message.model
        case "content_block_start":
            block = event.content_block
            if block.type == "fallback":
                model = block.to.model
```